# Getting a span limit that suits Grafana Cloud or another partner

Many observability platforms and proxies have a 1 MB request limit, so the amount of prompt and response text on a Claude OpenTelemetry span has to suit the receiver. For partner platforms, such as Grafana Cloud, New Relic, or Braintrust, the Claude Console picks a Full content span limit that the partner accepts. It does so when you choose that partner as the destination's **Provider**.